**Q: Claude Code can't reach the Workday Developer Agent. I assume the plugin has no diagnostics and I have to check everything by hand?**

That assumption is mistaken. The Workday Developer Agent plugin for Claude Code includes a command for this case. If the agent isn't reachable, run:

```
/dev-agent-doctor
```

The command checks three things: your install of `wdcli` (the Workday Developer CLI), your sign-in, and your IDE extension, meaning the Workday Developer Agent extension in VS Code or Cursor. These correspond to the pieces you set up before installing the plugin in Claude Code.